**videosdk.dll and the Zoom Video SDK for Windows**

`videosdk.dll` is the native C++ library of the Zoom Video SDK for Windows. Because the SDK is native C++, a Win32 application written in C++ talks to it directly and needs no wrapper. A C# WinForms application is in a different position: according to the Zoom plugin's UI Integration Guide in anthropics/knowledge-work-plugins, it requires a C++/CLI bridge that sits between the C# code and the native SDK.